**Decision Guide: When Claude Code Hooks Should Share Data Through Files**

The plugin-dev toolkit's hook-development skill, in the anthropics/claude-plugins-official repository, includes an advanced reference with patterns that write files under `/tmp`. These questions help choose among them.

**Do the hooks run in parallel?** If so, keep them independent. The reference says hooks run in parallel and advises designing them not to rely on one another. In its `PreToolUse` example for matcher `"Write"`, check-size.sh and check-path.sh (command hooks, timeout 2 apiece) and a content-safety prompt hook (timeout 10) all execute at the same time, which lowers total latency.

**Does a later event need what an earlier event learned?** Hook chaining via state fits this case, and the reference limits it to sequential events, for example PreToolUse then PostToolUse. It does not work for parallel hooks. The first hook saves a value with `echo "$risk_level" > /tmp/hook-state-$$`, and the second acts on it:

```bash
risk_level=$(cat /tmp/hook-state-$$ 2>/dev/null || echo "unknown")

if [ "$risk_level" = "high" ]; then
  echo "High risk operation detected" >&2
  exit 2
fi
```

If the file cannot be read, the level becomes "unknown", and only "high" leads to the stderr message and exit code 2.

**Is a hook repeating validation on the same file path?** Use the caching pattern. An `md5sum` hash of the path becomes the key in `/tmp/hook-cache-$cache_key`. The hook works out the file's age with `stat -f%m`, falling back to `stat -c%Y`, and if the age is under 300 seconds it returns the stored result and exits 0. Otherwise it performs the validation and writes the outcome, for instance `{"decision": "approve"}`, into the cache.